**Which URL loads Zoom's cobrowse agent portal, and how is the agent authenticated to it?**

Point the iframe's `src` at Zoom's `desk` frame template and pass the agent's JSON Web Token (JWT) in the `access_token` query parameter. The Cobrowse get-started guide in the Zoom plugin for Claude gives this code for the Zoom-hosted agent portal:

```javascript
const iframe = document.getElementById("agent-iframe");
iframe.src = `https://us01-zcb.zoom.us/sdkapi/zcb/frame-templates/desk?access_token=${token}`;
```

Here `token` is the agent JWT, which your page obtains from your own token service before setting the source. The string is a JavaScript template literal, so keep the backticks for `${token}` to be substituted. The element ID `agent-iframe` is the one used in the guide's example page.